Someone estimating what an organization owes for a Claude Team plan has to account for applicable taxes separately, since the figure on the organization's Billing page leaves them out. How tax is handled depends on the region. The pre-tax figure in question carries the label "Projected total" on that Billing page.